**`resources` as a list of repository mounts**

`resources`, spelled `Resources` in the C# and Go SDKs, is the array passed when a Claude Managed Agents (beta) session is created. Each `github_repository` entry in it mounts one repository in the session sandbox, so two entries mount two repositories. In Python:

```python
session = client.beta.sessions.create(
    agent=agent.id,
    environment_id=environment.id,
    resources=[
        {"type": "github_repository", "url": "https://github.com/org/frontend"},
        {"type": "github_repository", "url": "https://github.com/org/backend"},
    ],
)
```

A private repository also needs an `authorization_token` in its entry, or the clone fails after the session is created.